Claude Opus 4.7 sits just above the cutoff for a warning on Amazon Bedrock's `bedrock-runtime` endpoint, where Claude 4.6 and earlier models might reject a certain beta header with a 400 error. Opus 4.7 carries no such note, nor do Claude Opus 4.8, 5, 5.5 and 5.6, Claude Sonnet 5, 5.5 and 5.6, or Claude Haiku 5.5. The header is `thinking-display-titles-2026-12-01`, and these models are listed as plain beta on the Messages API for the feature it enables: thinking titles, the brief status lines streamed during reasoning.